**Letting Claude read the roster and ledger directly**

Priya, a payroll accountant at a software company, downloads a staff list from one system and payroll entries from another, then hunts for the hiring plan in a shared drive. She wants Claude to fetch this data itself.

In Claude Cowork, she adds a connector, a link between Claude and an outside tool, for each system Claude should use in the headcount reconciliation:

- **Gusto** pulls the active roster by cost center, employment type, and start date.
- **NetSuite** reads payroll postings to the general ledger (GL) by cost center for the period.
- **Google Drive**, which is optional, reads the approved headcount plan from the FP&A (financial planning and analysis) planning folder.

Priya controls the permissions and access for each connected tool. Claude is more powerful when it works directly with these systems.